Super Teacher founder Tim Novikoff stated his company's stance on child safety in Anthropic's case study: "We take no risks with children, or their data and privacy." Super Teacher is an AI tutoring platform for elementary schools that uses Claude. Novikoff went on to say that Claude helps make the engineering team and lesson creators more productive, and that it does so without compromising the company's commitment to safety and quality.